Section 6.1.2 of the FDA Clinical Protocol Template in the anthropics/healthcare clinical-trial-protocol skill uses firm wording on one point: "The protocol must state explicitly the dose-limiting effects that are anticipated." It adds that, if applicable, the protocol should state the conditions under which a dose change will be made, particularly failure to respond or toxic or untoward changes in stipulated indicators, such as white blood cell count in cancer chemotherapy.